Mapping tools fill a minimal container image at a land-surveying firm, and the team wants agents to work inside it, one job per container. In the spawn-script setup of Claude Managed Agents (beta), a host script launches a sandbox per session, and the image needs the `ant` CLI with its worker as the entrypoint:

```dockerfile
FROM your-base-image
ARG ANT_VERSION=2.24.0
ARG TARGETARCH
RUN ARCH=$([ "$TARGETARCH" = "arm64" ] && echo arm64 || echo amd64) && \
    curl -fsSL "https://github.com/anthropics/anthropic-cli/releases/download/v${ANT_VERSION}/ant_${ANT_VERSION}_linux_${ARCH}.tar.gz" \
    | tar -xz -C /usr/local/bin ant
WORKDIR /workspace
VOLUME /workspace
ENTRYPOINT ["ant", "beta:worker", "run"]
```

At startup, the sandbox takes its session details from environment variables, handles that single session, and exits. Because the firm's image is minimal, the team should check that the base provides `/bin/bash`, which is required. The build uses `curl` for one purpose only, downloading `ant`.